**A colleague told me Claude Sonnet 4.5 lives on in Google Cloud and Sonnet 4 on Bedrock. I'm checking that before I update our batch cost model.**

Your colleague has the two swapped. Claude Sonnet 4.5 is retired except on Amazon Bedrock (bedrock-runtime). Claude Sonnet 4 is retired except on Claude Models on Google Cloud (Google managed).

For the cost model, the two rows look the same. The listed Message Batches API price for both Sonnet 4.5 and Sonnet 4 is $1.50 / MTok for batch input and $7.50 / MTok for batch output, where MTok stands for a million tokens. Claude Sonnet 4.6, which carries no retired label, is listed at those same batch rates of $1.50 and $7.50.